**Q: I came across something called Abo Fles in the Claude marketplace. What is it for?**

Abo Fles (written ابو فليس in Arabic script) is a plugin listed in the Claude marketplace on claude.com. Its listing says that it picks the right Claude model and effort for every subagent, meaning each helper agent that handles part of a task. The stated aim is that "cheap jobs stop running on expensive settings." The choice of model and effort is made for each subagent rather than once for all of them. The plugin also reports cost: according to the listing, each task ends with a receipt in real tokens and dollars.